Arithmetic won't translate an old `budget_tokens` number into a setting for Claude Sonnet 5.6, which rejects thinking budgets, because budgets and levels have no set correspondence. The choice comes from testing. Run the Messages API workload with adaptive thinking at `medium` first, then compare until two or three of the levels `low`, `medium`, `high`, `xhigh` and `max` have been tried. The value under test is effort, passed in Python as:

```python
output_config={"effort": "medium"},  # or "max", "xhigh", "high", "low"
```